**Q: I configured my `Anthropic` client with custom retry settings. Now I have to call a path that the SDK has no method for, and I'd hate to rebuild that retry logic by hand. Is there a way to reuse the client?**

Reuse it directly. The Anthropic Python SDK exposes HTTP verbs on the client, among them `client.get` and `client.post`, for requests to undocumented endpoints. Options set on the client, retries included, are respected on those calls.

```python
import httpx2
from anthropic import Anthropic

client = Anthropic(max_retries=5)

response = client.post(
    "/foo",
    cast_to=httpx2.Response,
    body={"my_param": True},
)
print(response.json())
```

Swap `"/foo"` for your path and `body` for your payload. The call passes `cast_to=httpx2.Response` and reads the result with `response.json()`; `httpx2` is the HTTP library that the SDK sends its requests with.